`computer_20251124` works with these models as a beta version of Claude's computer use tool: Claude Fable 5.1 and 5, Claude Mythos 5.1 and 5, Claude Opus 5, 4.8, 4.7, 4.6 and 4.5, and Claude Sonnet 5 and 4.6. On Amazon Bedrock, Claude Fable 5.2, Claude Mythos 5.2, Claude Opus 5.5, Claude Sonnet 5.5 and Claude Haiku 5.5 also accept it. The `computer-use-2025-11-24` beta header is required. A `tools` entry looks like this:

```json
{
  "type": "computer_20251124",
  "name": "computer",
  "display_width_px": 1024,
  "display_height_px": 768,
  "display_number": 1
}
```